`group_type` on rate limits was deprecated in version 1.74.0 (2026-09-18) of the Anthropic Go SDK, the same release that added `group` with `display_name` to rate limits. Workspace rate limits were extended ten days later in version 1.76.0 (2026-09-28), which added `include_inherited` and `source`.